An agent built with the Python Claude Agent SDK may use tools its developer authored with `@tool` alongside built-in and MCP tools. Arcjet Guard treats these differently: authored tools get wrapped with `guard_tool`, while unwrapped built-in and MCP tools are covered by `guard_hooks` on `PreToolUse`. The same `guard_hooks` also handles `UserPromptSubmit` inbound. The Arcjet plugin in the Claude marketplace provides this integration through its `integrate-arcjet-guard-claude-agent-sdk-py` skill.